**"The user is on a watch right now"**

A hiking companion app works on both phone and smartwatch. When a message comes from the watch, Claude should reply in one short line, but only for that reply. The developer currently inserts a note and then deletes it from the history on the next turn so that it stops applying and stops costing tokens.

Claude Platform has a turn-scoped system message for this. It is a kind of mid-conversation system message, meaning a system instruction added partway through a conversation, and it applies only until the next user message. After that it stays in the history but renders nothing and costs no input tokens.

So the app adds the "one short line" instruction as a turn-scoped system message and never removes it. When the hiker writes again, the instruction has already lapsed.